Comparing the repository list being sent with a current read of that same list shows which entries are new. Any entry that the read doesn't have in that list counts as added in the Claude Tag API (a beta for Claude Enterprise organizations only). Requests that include such an entry are the ones that can produce the API's status `400` repository errors.